One hour is the longest lifetime recommended for the token that authorizes transcription requests to Zoom Scribe, and shorter expirations also fit the guidance. That token is a JSON Web Token signed with `HS256`, whose issuer claim carries the Build-platform credential identifier that Scribe uses. Requests present it as a bearer token. The partner-built Zoom plugin in the anthropics/knowledge-work-plugins repository describes this Build-platform JWT model in its Scribe skill as the way the Zoom Scribe API handles authentication.